Every job for a museum's exhibit-label writer opens with the same pasted block of house rules about dates, artist names and label length. The developer would rather have those rules waiting for the agent before its first run.

Claude Managed Agents memory stores (public beta) handle this. A memory store is a workspace-scoped collection of small text documents that persists across sessions, and it can optionally be seeded with reference material before any session runs. In the Python SDK, `memories.create` takes the store ID as its first positional argument, followed by a `path` and the `content`:

```python
store = client.beta.memory_stores.create(
    name="Label Style",
    description="House rules for exhibit labels.",
)
client.beta.memory_stores.memories.create(
    store.id,
    path="/formatting_standards.md",
    content="Dates are ISO-8601. Artist names come first on every label.",
)
```

The SDK sets the `agent-memory-2026-07-22` beta header on these calls automatically. Credentials, API keys and tokens never belong in seeded content, because memories are returned verbatim into later sessions.